Before a grant-matching research agent goes live, its developer has to fill in a cost estimate and choose output limits. A typical run makes dozens of lookups, each one chosen from what the previous one returned, and test logs show reasoning popping up in the middle of the loop.

All three details point to interleaved thinking, Claude's thinking between tool calls, which is on by default in the Messages API as part of adaptive thinking. It matters to developers whose agent's next step depends on a tool's output, who see reasoning partway through a tool loop, or who set output limits or estimate cost for tasks with many tool calls. For the estimate, each round of thinking is billed as output and then as input for the rest of the turn. For the limits, `max_tokens` applies to each request and doesn't bound the whole loop; a task budget gives Claude a target for the turn.